**Token endpoint** and **Registration endpoint (optional)** are two fields of the Tunnel OAuth configuration on a Claude Enterprise MCP tunnel connector. The first takes the endpoint's `https://` URL on the tunnel hostname of the authorization server's route (the route name plus the tunnel domain), such as `https://auth.abc123.tunnel.anthropic.com/oauth/token`. The second takes a URL of the same kind, such as `https://auth.abc123.tunnel.anthropic.com/oauth/register`. Dynamic client registration requires the registration value, and with your own OAuth client that field must be blank.